Comply, counter, engage or ignore: these are the four options presented to someone who has received a DMCA takedown notice and triages it with Anthropic's ip-legal plugin. They come after the incoming notice has been read and assessed for license, fair use, defects, compliance with §512(g) by the host, and credibility of the sender. A recommendation and a written triage memo complete the work. In the anthropics/claude-for-legal repository this is the `--respond` mode of `/ip-legal:takedown`.